**MCP tunnels: HIPAA status**

MCP tunnels on Claude Platform are not eligible for HIPAA. A tunnel connects a workspace to an organization's private Model Context Protocol (MCP) servers so that the Messages API and Claude Managed Agents can call them. The feature is in research preview on the Claude API for every model, and the HIPAA entry in its data handling status reads "Not eligible", the same value recorded for zero data retention.